**Decision guide: which way to construct the Go client for the Claude API**

The Anthropic Go SDK builds every client with `anthropic.NewClient`. What varies is the set of options handed to it, and the options come from `"github.com/anthropics/anthropic-sdk-go/v2/option"`, a package imported alongside the main `"github.com/anthropics/anthropic-sdk-go/v2"` package.

*Are you developing on your own machine?* Pass nothing. The client resolves credentials from `ANTHROPIC_API_KEY`, or `ANTHROPIC_AUTH_TOKEN`, or an `ant auth login` profile. Choose this over writing a key into your code.

```go
client := anthropic.NewClient()
```

*Must this client use one specific key that your code supplies?* Use `option.WithAPIKey`. Reserve it for situations where injecting a particular key is really required; otherwise the environment-based form is the better choice.

```go
client := anthropic.NewClient(
    option.WithAPIKey("your-api-key"),
)
```

*Is your API key not scoped to a single workspace?* Name the workspace yourself by sending the `anthropic-workspace-id` header, set through `option.WithHeader`. The value is a workspace id beginning with `wrkspc_`.

```go
client := anthropic.NewClient(option.WithHeader("anthropic-workspace-id", "wrkspc_..."))
```

The table condenses the three cases:

| Situation | Argument to `NewClient` |
|---|---|
| Local development, credentials in the environment or a login profile | none |
| A specific key has to be injected | `option.WithAPIKey("your-api-key")` |
| The key is not tied to one workspace | `option.WithHeader("anthropic-workspace-id", "wrkspc_...")` |